An engineering director at a payments startup is drafting a policy on which steps her team's coding agents may complete without a person. She wants to know where a larger company draws that line. Block, the company behind Square and Cash App, offers one answer. In an interview with Anthropic published October 8, 2026, Bradley Axen, Block's Head of AI Capabilities, said some things are so critical that they need guarantees, and "we're not ready to let LLMs loose on our codebase." Block therefore always keeps three kinds of action in human hands: merges to main, deploys to production, and related changes such as feature flags. Large language model (LLM) agents at Block can still write code changes, but the steps that put code into the main branch or into production belong to people.